**Questions and answers: a Claude Enterprise MCP tunnel after its first install**

*What does the setup component leave behind?*
In the tunnel stack, the software that you run on your own pods or hosts, the setup component can create the certificates. One is a certificate authority (CA) that lasts 5 years, and the other is a 90-day server certificate that the CA signs and that identifies your proxy to Anthropic. Setup also stores values, such as a domain or an ID.

*A domain was entered incorrectly. Is it fixable?*
Yes. When setup has saved the wrong domain or the wrong ID, the fix is to correct the value that setup stored.

*The tunnel has a CA that nothing uses. Does that matter?*
It can, because a tunnel holds at most 2 CAs, and every CA that isn't revoked counts toward that number, expired ones included. At the limit, claude.ai shows "Limit of 2 certificates reached", or setup fails. Revoking an unused CA is one of the setup repairs for a Claude Enterprise MCP tunnel.

*Which credential lets the setup component revoke a CA?*
A setup token does. An Owner or Primary Owner creates it in claude.ai with a lifetime of 1 or 7 days, and it lets the setup component add, view and revoke that tunnel's CAs. Installs that use their own certificates need no setup token.

*What falls under configuration?*
The configuration of a Claude Enterprise MCP tunnel takes in proxy settings and chart values. The proxy is the part that connects to your MCP servers, over IPv4 only, and the chart is the Helm chart used for a Kubernetes deployment.